**A session that seems frozen after lunch**

Amara, a data analyst, asks Claude to refresh a reporting pipeline and steps away. An hour later nothing has moved, and she asks her platform team to log in to the server and answer whatever question is blocking it.

There's nothing to answer on the server. Her work runs in a Claude Code self-hosted environment (public beta on Team and Enterprise plans), where a runner process executes cloud sessions on the company's infrastructure with no terminal attached. A tool call that nothing pre-approves prompts through the session UI, and an unanswered permission prompt stalls the turn until the user responds there. Amara needs to open the session and answer the prompt.

If the same tool keeps stalling sessions, the operator can pre-approve it by appending `--allowed-tools` with a matching rule after `"$@"` in the wrapper script that the runner starts in place of Claude Code.